Someone at a climbing-gym franchise has been squeezing bookkeeping into titles, producing assistants called "RouteNotes_Leeds_ownerSam_pilot". Staff cannot read the list, and scripts split the titles on underscores.

An agent in Claude Managed Agents (beta) has three fields that divide this job. The required `name` is a human-readable label. The optional `description` says what the agent does. The optional `metadata` stores arbitrary key-value pairs for the developer's own tracking. With the Python SDK's `client`:

```python
agent = client.beta.agents.create(
    name="Route Notes Writer",
    model="claude-opus-5-6",
    description="Writes short notes for newly set climbing routes.",
    metadata={"branch": "leeds", "owner": "sam", "stage": "pilot"},
)
```

The keys `branch`, `owner` and `stage` are the franchise's own choice. In the documented example, an agent created without the two optional fields returns `"description": null` and `"metadata": {}`.